The single-change rule in eval hill-climbing of a Claude-powered app (edit, rerun a fixed eval, repeat) applies to root-cause fixes as well. One change means one hypothesis about why cases fail, delivered as one unified diff. The diff may touch several places, provided that every hunk serves the same behavior. After the run, the patch is kept in full or reverted in full, with no picking of individual hunks.